Samir schedules bulk translation jobs for a publisher of hiking guides. His monitoring script needs a deadline for each job sent to Claude, and so far he has hard-coded a number that he made up.

The Message Batches API attaches an expiry timestamp to the batch itself, in the `expires_at` field. In the example output of the Claude Cookbook's tutorial of October 8, 2024, that timestamp fell exactly 24 hours after `created_at`: the batch was created on 2024-10-08 at 00:23:58 UTC and set to expire on 2024-10-09 at 00:23:58 UTC. The value was already present while the batch was `'in_progress'`. Samir can read the field through the Python SDK's beta namespace instead of guessing. He should also handle `expired`, one of the result types that the tutorial checks for on individual requests.

```python
import anthropic

client = anthropic.Anthropic()
batch = client.beta.messages.batches.retrieve(batch_id)
print(batch.created_at, batch.expires_at)
```